**Resuming from the newest row in the warehouse**

An analytics engineer at a grocery delivery company loads chats from the Claude Compliance API into a warehouse. To fetch the next batch, her job looks up the ID of the last chat it stored and sends that as `after_id`.

That approach constructs a cursor from an object ID, which Compliance API clients should never do. Pagination cursors are opaque strings: the client copies them without interpreting or building them. For `after_id` and `before_id`, the value must be the `first_id` or `last_id` that the previous page returned. A cursor that cannot be decoded gets a 400 `invalid_request_error`.

The job should save the cursor from each response next to the loaded rows, send it back exactly as received, and end the loop when the response's `has_more` field is `false`.